**Q: The Zoom plugin's rest-api skill has an examples folder and a references folder. When I need the exact path of a Commerce endpoint, I've been copying it out of the examples. Is that the intended way?**

No. The rest-api skill of the partner-built Zoom plugin in anthropics/knowledge-work-plugins assigns the two locations different jobs. The Commerce reference, `skills/rest-api/references/commerce.md`, is the file to use for endpoint discovery and inventory, and its paths are generated from the official Zoom API Hub `paths` object. The `../examples/` folder is meant for orchestration patterns, and the reference says explicitly not to treat it as the canonical source of path names. Take path names such as `/commerce/quotes/{quoteReferenceId}` from the Commerce reference.